A city parks department's developer wrote a check that fails whenever the monthly Claude cost export contains a line without a program code. It fails every month, even though the staff insist that they label all of their work.

The check rests on a wrong assumption. A Usage and Cost Analytics API response grouped by `tags.claude_apps[cost_code]`, which counts tags on claude.ai projects, chats, and Claude Code and Cowork sessions, has one row for each tag value with usage or cost. It has one more row for usage with no value. Some cost has no tag value even for a member who tags everything, so careful staff can't be counted on to empty that row.

The developer drops the check and displays the row as "unassigned." This kind of report is in beta for eligible Claude Enterprise organizations.